After adding a Stop button to his research assistant, Callum wants to tell users which of their messages were still waiting when they pressed it. On one machine his code gets a useful object back, and on another it crashes on `undefined`.

In the TypeScript Agent SDK, `interrupt()` resolves with an interrupt receipt of type `SDKControlInterruptResponse`:

```typescript
type SDKControlInterruptResponse = {
  still_queued: string[];
  cancelled?: string[];
};
```

The receipt comes only from a CLI that advertises the `interrupt_receipt_v1` capability in `SDKSystemMessage.capabilities`, which requires Claude Code v2.1.205 or later. Earlier CLIs answer the interrupt with an empty success payload, so `interrupt()` resolves to `undefined`. Callum guards for both outcomes:

```typescript
// q is the Query returned by query()
const receipt = await q.interrupt();
if (receipt) console.log(receipt.still_queued);
```